The Google Drive integration in Claude.ai lets Claude pull relevant files without the user uploading them by hand. It has to be enabled first. When preparing a presentation from research, this means materials kept in Google Drive, such as the paper or its data files, can reach Claude through the integration for use in slide outlines and speaker notes.